In the Claude Code VS Code extension, a session shared to your phone or browser gets its title from the conversation history or first prompt, because the command there doesn't accept a name, and no QR code is displayed as it is in the CLI. After connection, you reach the session through the URL posted in the conversation, the clickable **Remote Control** indicator in the prompt box footer, or the session list at claude.ai/code. Typing `/remote-control` or `/rc` in the prompt box starts all this, and a second `/remote-control` ends the connection.